**Q: What kind of credential do the organization webhooks endpoints on Claude Platform want? I have an admin token from the `ant` CLI.**

The organization webhooks endpoints accept an access token with the `org:admin` scope, the short-lived token that lets a person or service account manage a Claude Console organization. There is one more condition: the token has to be scoped either to the default workspace or to no workspace at all. A token tied to some other workspace doesn't qualify, even if it carries `org:admin`. To obtain a token with no workspace scope, run `ant auth login` with `--scope "org:admin"` in place of `--admin`, under a separate profile name such as `webhooks`.